**Q: I heard I can try mcp-server-fhir against launch.smarthealthit.org without logging in at all. Is that real?**

It is. mcp-server-fhir, the FHIR server in Anthropic's `healthcare` plugin, works with no auth against `launch.smarthealthit.org` when you use the bare `/v/r4/fhir` URL. Things change if you want a SMART login against that site. In that case the server needs a sim-encoded `iss` (the issuer URL), which you obtain from the site's launcher UI. So the bare URL serves unauthenticated access, and the sim-encoded `iss` serves SMART sign-in. The README lists this behavior among the server's limitations.